A film-festival scheduler built with the Messages API checks screens, runtimes and guest availability across dozens of tool calls. Its developer wrote a counter that aborts the loop midway, because lowering `max_tokens` never seemed to shorten the whole job.

The parameter was doing what it is designed to do. `max_tokens` applies to each request separately, and a tool loop consists of many requests. With interleaved thinking, which is Claude's reasoning between tool calls and is on by default through adaptive thinking on models such as Claude Opus 5.6, thinking can recur after any result. A value like `max_tokens=16000` therefore limits one request and places no bound on the full loop.

The feature suited to this goal is a task budget, which gives Claude a target for the turn. `max_tokens` stays in place as the limit on each individual request.